# Configuration review: a Claude for Government connector override

An organization owner in Claude for Government wants to replace a connector inherited from the tenant. A connector links Claude to a Model Context Protocol (MCP) server that publishes callable tools. The owner's draft:

```
Name:            Help Desk
Inherited name:  help-desk
Transport:       not checked
Authentication:  OAuth (members sign in)
Tool policy:     expected to carry over from the tenant
Provider:        has us create an app and copy its client ID
```

**Name.** The space makes `Help Desk` invalid; only a to z in either case, digits, hyphens, and underscores are allowed. Overriding also requires the inherited name, so use `help-desk`. Claude Desktop displays the capitals as typed. If this organization already has a connector with that name, even capitalized differently, the new one replaces it and its tool policy.

**Tool policy.** It won't carry over. The inherited connector's details and stored secret are not copied, so re-enter the server address, authentication, and tool policy (which tools members can use). The override is created with **Add connector** and is possible only if no higher level has locked the **Connectors** card.

**Transport.** Confirm whether the server supports HTTP or SSE and select the match, since this controls how Claude talks to it.

**Authentication.** A provider that has you create an app and copy a client ID calls for **OAuth (pre-registered app)**. Members each sign in through the app registered in advance.

**Final step.** Either OAuth option shows a checkbox confirming the server address is exactly right, since the server chooses the page where members sign in. When sign-in happens elsewhere, for instance with a tenant ID set for a Microsoft Entra app, both addresses are named, so verify each.